`artifact-style.md`, which sets the house look for HTML pages in Anthropic's small-business plugin, contains two prohibitions about appearance. Skills may not invent a new palette of their own: every artifact uses the shared tokens (CSS variables), because a one-off look "defeats the entire point of a house style." Skills also may not add a hero, an illustration or marketing copy, and the stated reason is that the pages "are operating tools, not pitches."